**When custom permissions are needed for Claude Code Action's GitHub App**

Someone who needs custom permissions for the GitHub App behind the Claude Code Action, or who simply prefers setting it up manually, can build the app from scratch on GitHub. The "New GitHub App" button that begins the process is found in the organization's settings, or at https://github.com/settings/apps when the app is personal. The anthropics/claude-code-action repository documents this hand-configured path in `docs/setup.md` under the heading "Option 2: Manual Setup".